Every Monday, Claude sends follow-up notes from a property manager's Google account to tenants. During an early run he clicked an approval to get past the prompt, and now the notes go out without his review.

The recurring job is a scheduled task that uses Claude's Gmail connector, and the option he chose was **Allow for all scheduled runs**. Selecting it when Claude asks lets later runs use that tool without asking.

To undo it, he opens the scheduled task, sets it to **Manual**, and removes any approval listed under **Always allowed**. Each scheduled task has its own approval mode, so he should select **Manual** on every task that uses Gmail if he wants to approve each change. When Claude next asks, **Allow once** approves only that change, and Claude asks again the next time.